Anthropic's Prompt Engineering Interactive Tutorial exists in a second form besides its GitHub repository, anthropics/prompt-eng-interactive-tutorial. That form is a Google Sheets version, which uses Anthropic's Claude for Sheets extension. The README recommended the Sheets version on the ground that "it is more user friendly." The tutorial was written for models that have been retired and is no longer maintained.